To get a comprehensive code review of a pull request, the GitHub repository anthropics/claude-code-action keeps a command that has Claude carry out the review using subagents for key areas. The instruction reads:

```
Perform a comprehensive code review using subagents for key areas:
```

That command is described as "Review a pull request", and it is defined in the file `.claude/commands/review-pr.md` in the Claude Code Action repository.